**pyright complains about `message["content"]` on beta messages**

I moved to the Anthropic Python SDK v2. pyright now reports `message["content"]` where `message` is a `BetaMessageParam`, and it dislikes `output_config` on a user message. Doesn't every message have content?

**Answer:** Not in the beta types. `BetaMessageParam` is now a union by role, and its system member, `BetaSystemMessageParam`, makes `content` optional. Either read the value with `message.get("content")`, or confirm beforehand that `message["role"]` is not `"system"`.

As for the second report, `output_config` and `clear_at` are keys that belong to `BetaSystemMessageParam`, so user and assistant messages can't carry them. Both changes concern type checking only, and both apply to `BetaMessageParam` alone, leaving the non-beta `MessageParam` out.